**Trying Zoom GraphQL queries interactively**

Developers who want to browse Zoom's GraphQL schema, write queries in an interactive editor with auto-complete and syntax highlighting, look back through earlier queries, or read embedded documentation can do all of it in one place, provided they have beta access. The partner-built Zoom plugin in Anthropic's knowledge-work-plugins repository names that place in its GraphQL reference: the GraphQL Playground, found at https://nws.zoom.us/graphql/playground.